Claude Code explores a codebase's files on its own, with no need for the user to point it at specific paths. It can summarize what a project does, identify the entry point, or locate a piece of functionality. A prompt such as this one is enough:

```
Give me a 5-bullet summary of what this codebase does and where the entry point is.
```

When the exact symbol or filename is unknown, asking Claude Code is often faster than `grep`.